**`multiagent` in `anthropic_beta_agent`**

`multiagent` is the optional multiagent orchestration configuration on the `anthropic_beta_agent` resource of the Anthropic Terraform provider. It contains two optional nested blocks, `coordinator` and `multiagent_20261001`. The `coordinator` block carries an `agents` list of agents that the coordinator may spawn as session threads, and `multiagent_20261001` carries the `advisor`, `subagents` and `workflows` settings. The documentation's example uses the second block:

```terraform
multiagent = { multiagent_20261001 = { workflows = { enabled = {} } } }
```